Invite links, which admins share so teammates can join a Claude Team or Enterprise organization, come with an automatic rule for seat assignment. Each new member who joins via the link is placed in the lowest available seat tier. If none are available, the assignment defaults to a standard seat. Invite links are not offered to organizations that use SSO, so this rule does not come into play for them.